Writing a CLAUDE.md project context file from scratch can be avoided by having Claude Code draft one. According to Anthropic's guide of November 25, 2025, the draft usually covers build commands, test instructions, key directories and detected coding conventions, drawn from the code structure, configuration files, package files and existing documentation. The user enters the project folder, starts a session, and types the command `/init`:

```
cd your-project
claude
/init
```